If you rotate a token, archive a credential or delete one while a Claude Managed Agents session is in progress, the session picks up the change without being restarted. This holds for credentials kept in a vault, the beta feature for registering a user's third-party credentials once and referencing them by ID. The mechanism behind it runs on a periodic basis, in the course of a session as well as over the vault lifecycle, and is known as re-resolving credentials.